**I replaced my expired client certificate, but every Claude Code request still comes back with an HTTP error from our gateway. Why no automatic reload?**

Restart Claude Code, and it will load the new certificate and key. The automatic reload of mutual TLS (mTLS) files depends on how the gateway refuses the old certificate. If it resets the connection or rejects the TLS handshake, Claude Code (v2.1.232 or later) re-reads the files named in `CLAUDE_CODE_CLIENT_CERT` and `CLAUDE_CODE_CLIENT_KEY` and retries with the new pair. Your requests are failing with an HTTP error after the replacement, and in that case a restart is the way to get the new files loaded.